**Q: I've defined plenty of Claude API tools and always squeezed sample arguments into the description text. I just noticed `input_examples` in a cookbook. Is that a string of prose, or something structured?**

Structured. In the Claude Cookbook tutorial on Programmatic Tool Calling (November 24, 2025), `input_examples` is a list of sample input objects, each matching the tool's `input_schema`. It sits in the tool definition beside `name`, `description` and `input_schema`.

For `get_expenses`, whose schema requires the strings `employee_id` and `quarter`, the examples look like this:

```python
"input_examples": [
    {"employee_id": "ENG001", "quarter": "Q3"},
    {"employee_id": "SAL002", "quarter": "Q1"},
]
```

The tutorial's baseline Python code sends these definitions to `claude-sonnet-4-6` through `client.beta.messages.create` with `betas=["advanced-tool-use-2025-11-20"]`.